A sourdough-coaching app on Claude Sonnet 5.5 guides bakers through folds and proofs, so a long wait comes before each message. The developer pings the API through every wait to keep the chat stored, and the pings add up. When every turn follows a pause of 6 minutes or more, the 1-hour prompt cache setting is the better fit than keep-alive requests that refresh the 5-minute cache. In Anthropic's September 24, 2026 triage measurement on Claude Sonnet 5.5, the gap grew with pause length. Re-billing each keep-alive session's own tokens at 1-hour prices, keep-alive cost 7% more at 6-minute pauses, 9% to 10% more at 20 minutes, and 66% to 73% more at 45 minutes. Compared run by run, the 45-minute penalty was 64% to 80%. The app should drop the pings and use the 1-hour duration.